**`navigate` input handling, sketched in Python**

`navigate` is the browser use tool (`browser_toolset_20260801`) member that loads a page or moves through history. Its handler should accept the history keywords first, add `https://` when no scheme is present, then parse the URL and refuse any scheme besides `http` or `https`.

```python
from urllib.parse import urlparse

def resolve(url: str) -> str:
    if url in ("back", "forward", "reload"):
        return url
    if not urlparse(url).scheme:
        url = "https://" + url
    if urlparse(url).scheme not in ("http", "https"):
        raise ValueError("Unsupported URL scheme")
    return url
```

Send a refusal back to Claude as an error result. The scheme check relies on a URL parser, never a string prefix.